**Okay, long story: a client sent me a folder with budget.xlsx, proposal.docx, contacts.csv and notes.md, and I want Claude to answer questions over all of it. Same handling for every file?**

Two different paths apply. The Claude API `document` block doesn't support file types such as .xlsx and .docx, so convert budget.xlsx and proposal.docx to plain text yourself and include the resulting content directly in the message content.

The files contacts.csv and notes.md are already plain text, so no conversion step is needed. They have one more option: you can also upload them with an explicit `text/plain` content type. An uploaded file is referenced from a `document` block by its Files API `file_id`, and plain text documents support citations once `"citations": {"enabled": true}` is set.